Claude Managed Agents is a beta feature, and its beta header is `managed-agents-2026-04-01`. Four platforms offer it, each with beta status: the Claude API, Amazon Bedrock, Claude Platform on AWS, and Claude Models on Google Cloud (Anthropic managed). None of these four lists the feature at a status other than beta.